Every quarter, a regional sales director named Tomasz reads numbers off his CRM, retypes them into slides, and then rewrites the same facts a second time for a handout a customer can take away. He wants the files made from the account data directly.

Claude handles this once it has access to his sales tools and work. It builds decks and documents from CRM data, for example a territory review, an account plan, or a customer one-pager. Tomasz gives it access by adding a connector for his CRM. A connector is the link that lets Claude search a tool his team already uses and take actions in it. He then asks for the deliverable he needs: a territory review deck for leadership, an account plan for his largest customer, or a one-pager for a buyer.